**Migrating to MCP TypeScript SDK v2. Where did `extra.signal`, `extra.authInfo` and `McpError` go?**

All three have new names in v2 (`@modelcontextprotocol/server`), and so does `ErrorCode`. The SDK v2 guide in the mcp-builder skill of Anthropic's anthropics/skills repository gives this mapping from v1 (`@modelcontextprotocol/sdk`):

- A handler's `extra.signal` becomes `ctx.mcpReq.signal`.
- A handler's `extra.authInfo` becomes `ctx.http?.authInfo`, written with optional chaining on `http`.
- `McpError` becomes `ProtocolError`.
- `ErrorCode` becomes `ProtocolErrorCode`.

The two handler values no longer sit side by side on one object as they did on `extra`. In v2 the signal is found under `ctx.mcpReq`, and the auth information is found under `ctx.http`.